A reader who treats a document as the complete record, and never returns to the underlying sources, loses whatever the writer omits. That reasoning is given to Claude Opus 5.6 when its concise style, tighter than that of Claude Opus 5.5, turns out too terse for work like legal review, which happens rarely. The model is told to set no target for words, pages or items, to keep individual points tight without dropping any, and to pair a short summary with a body as long as the material requires. Together these make up the full-detail system prompt addition.